`MobileRTCSDKInitParams` and `ZoomSDKInitParams` are the initialization objects on which the Zoom plugin's SDK logs reference, in Anthropic's knowledge-work-plugins repository, enables logging for Zoom's mobile SDKs. The iOS version sets `enableLog` and a log file prefix:

```swift
let initParams = MobileRTCSDKInitParams()
initParams.enableLog = true
initParams.logFilePrefix = "zoom_sdk"
```

The Android version sets `enableLog` and `logSize`, which is measured in MB:

```kotlin
val initParams = ZoomSDKInitParams().apply {
    enableLog = true
    logSize = 5 // MB
}
```